The user profile ID belongs on every request that you send for a customer who holds their own bucket under Enterprise Frontier Safeguards (EFS) on Claude Platform. After verifying the bucket, route those requests through the customer's linked workspace, the one created exclusively for them. Watch the routing closely: a workspace without that link accepts the customer's requests too, but it handles their data with its own key, bucket and retention settings.